A sociologist is revising a grant proposal in Microsoft Word the week before it is due. He wants help with a loose methods section, but he doesn't want to paste text elsewhere or lose sight of what was altered.

Claude for Word lets him draft and revise academic writing without leaving Word, because Claude works inside the document. There it helps structure arguments, tighten methodology sections, and give feedback on grant proposals or manuscripts.

His worry about losing sight of edits is met by the way changes arrive. They come in as tracked revisions, and he accepts, rejects, or adjusts them. He could keep a tightened sentence, discard a change that he dislikes, and reword another.